**What the text before the first period controls**

In `us.anthropic.claude-opus-5-5` and `eu.anthropic.claude-opus-5-5`, the model is Claude Opus 5.5 both times, and only the routing differs. On Amazon Bedrock, the text before the first period sets where AWS sends the request. Anthropic lists five such prefixes (`global`, `us`, `eu`, `jp`, `au`), though not every model takes all five, and AWS's Anthropic model cards can show a different set because AWS adds prefixes as a model ages. The routing itself is done by cross-region inference, or CRIS.